Since summaries drop some information, an agent's output should be checked for quality after its history has been condensed, and the moments when condensing happens should be watched. The token threshold can then be changed to fit what the workflow needs. These are the final steps that a Claude Cookbook tutorial, published November 24, 2025, gives for adopting SDK-based context compaction through the `compaction_control` parameter of the Claude Agent Python SDK. Teams running Opus 4.6 are told to use server-side compaction, which manages context automatically.